**Skill + MCP and Hook + MCP in Claude Code**

Skill + MCP is a Claude Code pattern in which MCP provides the connection to an external service and a skill teaches Claude how to use it well. For example, MCP connects to your database while a skill documents your schema and query patterns. Hook + MCP is a second pattern, where a hook (an action run at a lifecycle event) triggers external actions through MCP. An example is a post-edit hook that sends a Slack notification when Claude modifies critical files.